**Q: I added Relativity to `.mcp.json`. So the litigation-legal setup interview will count it as connected, right?**

No. The `/cold-start-interview` skill in the litigation-legal plugin (anthropics/claude-for-legal) treats those as two separate states. A connector listed in `.mcp.json`, the MCP (Model Context Protocol) configuration file, is only "available". It becomes "connected" when it is actually responding.

The skill's instruction to Claude is: "Check what's actually connected, not what's configured." Its stated reason is that confusing the two destroys trust. Your Relativity entry therefore shows that the connector is configured, and nothing more. To be reported as connected, it has to return a successful response to a simple MCP tool call, such as a list or a search.